**What goes in the URL for the users endpoint?**

*I'm writing a shell script against the Compliance API and want up to 500 users per call. Which organization ID belongs in the path?*

Use the `uuid` that List organizations returned, substituted for `{org_uuid}` in this cURL command:

```bash
curl --fail-with-body -sS -G \
  "https://api.anthropic.com/v1/compliance/organizations/{org_uuid}/users" \
  -H "x-api-key: $ANTHROPIC_COMPLIANCE_ACCESS_KEY" \
  -H "anthropic-version: 2026-10-21" \
  --data-urlencode "limit=500"
```

The Compliance Access Key must hold the `read:compliance_user_data` scope, or the call returns 403 Forbidden. Every user record includes `id`, `full_name`, `email`, `organization_role`, and `created_at`. Records are sorted by the date each person joined the organization, earliest first. If the response has `has_more` set to `true`, more users are waiting on the next page.